**Q: I've run CrowdSec for a while. My understanding is that Claude's CrowdSec skill goes beyond first-time setup and covers ongoing operations too. Correct?**

Correct. The CrowdSec skill in the Claude marketplace covers what its listing calls the full operational lifecycle of CrowdSec. That starts with installation and upgrades and continues through hub collection management, bouncer deployment and WAF/AppSec setup. It also includes enrollment in the CrowdSec Console, LAPI/CAPI connectivity and migration from fail2ban. The cscli tool is named in the skill's summary as well. Alongside those tasks, the skill covers troubleshooting of parsing failures, missing alerts and blocking issues, and it works across bare-metal/systemd, Docker and Kubernetes environments.